**As an admin, I'm wary of Claude Tag editing its own instructions. When it suggests a skill change, what does that look like, and who has the final say?**

It arrives as a pull request against your skills repository, opened under the Claude GitHub App identity and linked back to the thread that prompted it. You treat it like any contributor's pull request: approve it, edit it, or close it. Claude opens the pull request and you merge it.

If you want that review enforced, you can require a second approval on Claude's pull requests, so that a person has to approve a change before it reaches the default branch.